**Q: We locked our MCP server down so that it only accepts traffic from Anthropic's IP ranges. That means only our organization's Claude requests can reach it, right?**

It doesn't. Anthropic's outbound IP addresses, `160.79.104.0/21` and `153.61.208.0/20`, are shared by every Anthropic customer. When a request arrives from one of them, you learn that it passed through Anthropic, but the address says nothing about which customer sent it. Another customer's traffic would match your allowlist in the same way that yours does.

For that reason, the IP allowlist shouldn't be the only access control on your server. You can keep it as one layer, but you need an additional control alongside it to decide who gets access.